**Versions 5.2, 5.1, and 5 in two families**

A matching set of version numbers, 5.2, 5.1, and 5, appears twice among the models that can decide their own thinking depth through the Messages API on Claude Models on Google Cloud (Google managed) and Microsoft Foundry (hosted on Anthropic). One set belongs to Claude Mythos and the other to Claude Fable. That makes six models with adaptive thinking on either platform from these two families: Claude Mythos 5, 5.1, and 5.2, plus Claude Fable 5, 5.1, and 5.2.